**An `https:` URL is an `https:` URL, right? I assumed any secure link in my Claude Code mod would be clickable in VS Code, but one with `:443` in it isn't.**

The scheme alone isn't enough. In the VS Code extension and the Desktop app, the `href` of a mod's `Link` element also has to match what `new URL(href).href` returns for it. The one allowed difference is a missing `/` after the host. That spelling rule excludes three things in particular: an uppercase host, a space, and `:443` on an `https:` URL. Any of them makes the `Link` draw as plain text in those apps.

Drop the `:443`, lowercase the host, and remove literal spaces. To check a URL, compare it with `new URL(href).href`. In the terminal, this requirement doesn't apply.